**Q: We use an agent to answer mocked MCP tools in our plugin evals. Does it have to hit a model every single run, or can earlier answers be reused?**

They can be reused. In Claude Code, `claude plugin eval` saves agent-mock answers (replies from an agent standing in for MCP tools) from clean runs to `evals/results/<timestamp>/mock-recordings/`, together with an `ADOPT.txt` file. Recordings that you adopt live in a different place, `evals/mocks/.replay/<server>/`, and are answered without a model call. So the two directories have separate roles: `mock-recordings/` is output written by a run, and `.replay/<server>/` holds the adopted recordings. Both paths assume the default eval directory, `evals/`.